Nadia looks after connector access for a marketing agency with a Claude Enterprise organization. In a role's listing she finds the word `grant` on one row and reads it as the right to hand access to other people, next to rows saying `use` and `always_allow`.

The Claude API's List RBAC Role Permissions endpoint (beta; Claude Enterprise organizations only) ties each `action` to the kind of `resource`. A `connector_tool` grant carries a tool-access action, which is either `use` or `always_allow`. A `connector_scope` grant carries the scope action `grant`, which means that the role may receive the named OAuth scope when tokens are minted for the connector.

Nadia's `grant` row therefore describes a scope the role may receive in the connector's tokens. She splits her summary by `resource.type`, listing `connector_tool` rows as tool access and `connector_scope` rows as OAuth scopes.